token-doctor is one of the two skills in AI Adoption, a plugin in the Claude marketplace. According to the plugin's listing, the skill diagnoses where a user's Claude Code and Cowork spend goes. Its diagnosis covers six areas: length distribution, marathon share, sub-agent fan-out, model mix, cache rebuilds and per-project health.